Suppose someone outside your team is in a position to receive traffic that should reach your own MCP servers through a Claude Enterprise MCP tunnel. Copying a single credential, the connect token, could give them that ability. The remedy should not be scheduled for later: as soon as the leak is found or suspected, an Owner goes to the tunnel's page and starts shutting the access down.